Dana has just joined a sales team and wants Claude to pull up what the company already knows about her accounts before her first week of calls. A colleague points her to the Common Room plugin, a partner-built plugin in the anthropics/knowledge-work-plugins repository on GitHub.

Setup has three steps. First, she makes sure the Common Room MCP server (`mcp.commonroom.io/mcp`) is connected and authenticated in her Cowork settings. That server is the primary data source for everything the plugin does. Second, she may connect a calendar MCP server, which is optional and enables automatic meeting lookup in call prep and weekly briefings. Third, she installs the plugin.

Dana does not have to wait after installing. All of the plugin's skills and commands are available immediately, so she can type "Research [company]" or run `/weekly-brief` right away.